**Q: Is it safe to grab the first `tool_use` block from a browser use response and ignore the rest of `content`?**

That shortcut will lose actions. With the browser use tool (`browser_toolset_20260801`) on the Claude API, a single assistant turn from a supported model such as `claude-opus-5-6` can hold one `tool_use` block or several. Several in one turn make a batch action: for instance `left_click` on a search box, then `type` for the query, then `key` to press Enter. Walk the whole list, as in this Python SDK snippet:

```python
for block in response.content:
    if block.type != "tool_use" or block.toolset_name != "browser":
        continue
    print(block.name, block.input)
```

Run the blocks in the order they appear and answer each one, since the API rejects the next request if any call goes unanswered.